**What does `unpinned` mean in main.log?**

*Our design system plugin doesn't appear in Claude Desktop on third-party (3P), and `main.log` says `unpinned` next to its name. I pointed the marketplace at our branch, which I thought was fine.*

A branch or tag isn't accepted for a plugin that supplies a design system, the brand templates Claude follows for designs and slides. For a Git marketplace, set `ref` to the full 40-character commit:

```json
{
  "allowedPluginMarketplaces": [
    {
      "source": "github",
      "repo": "acme/brands",
      "ref": "3f9c1a7be04d52816f0c9d3e8a7b64125de0f983",
      "credentialKind": "userGit"
    }
  ]
}
```

In the Enterprise Admin Console, the commit goes in **Ref** under **Organization settings > Desktop 3P > Plugins**. If your marketplace is a file on a web server instead, the fix for `unpinned` is to set `manifestSha256` in the marketplace's entry.